**Decision guide: is Claude via AWS AI Factories a fit?**

Claude via AWS AI Factories runs Claude in a customer's own data center on a dedicated deployment built and operated by AWS. Four questions help an organization judge whether it applies.

**1. Is there a reason to run on premises?** Anthropic describes the offering as built for regulated and sovereign workloads. The customers it has in mind need dedicated compute, work in a highly regulated industry, or operate under strict data sovereignty laws that require keeping data on premises.

**2. Does the organization resemble Anthropic's examples?** Anthropic names three kinds of organization that could benefit from running Claude on critical workloads: chip makers protecting sensitive IP, trading firms running a proprietary strategy, and national agencies that need sovereign infrastructure for cyber defense.

**3. Which models does the work require?** Agents and applications can be built with Claude Opus, Claude Sonnet, and Claude Haiku models. Claude Fable models are treated differently, because access to them will vary by geography. A project that depends on Claude Fable should confirm access for its location.

**4. Is the location approved?** The offering is available in approved geographies only.

When the answers point toward the product, the next step is to contact the organization's Anthropic account team. Anthropic directs customers there for workloads where regulatory, security, or data sovereignty rules require data to stay in their data center.